**Did the install work?**

An intern at a library-software company has just installed the tool for listing Model Context Protocol (MCP) servers. She isn't sure it landed in the right place, and she doesn't want her first test to be a real publish.

The check for `mcp-publisher`, the official CLI for the MCP Registry (currently in preview), is its help flag:

```bash
mcp-publisher --help
```

A correct installation prints output that starts like this:

```text
MCP Registry Publisher Tool

Usage:
  mcp-publisher <command> [arguments]
```

A list of commands follows: `init`, `login`, `logout`, `publish`, `status` and `validate`. When she wants more information about one of them, the pattern is `mcp-publisher <command> --help`. To read about publishing before trying it, for example, she runs `mcp-publisher publish --help`.